An administrator at a marketing agency delivers AWS settings to Claude Desktop on 3P (the app on a third-party inference provider) from a bootstrap server, and staff report being asked to approve them.

These keys are labeled "Consent required": `inferenceBedrockSsoStartUrl`, `inferenceBedrockSsoRegion`, `inferenceBedrockSsoAccountId`, `inferenceBedrockSsoRoleName`, `inferenceBedrockProfile`, `inferenceBedrockAwsDir` and `inferenceBedrockAwsCliPath`. A value that a bootstrap server delivers for one of them applies only after the user approves it, unless machine-scoped device management set that server's address. The `trustBootstrapDelivery` key overrides that default.

To avoid the approval step, he can set the server's address through machine-scoped device management, or put the values in an MDM profile, the local configuration file or the Enterprise Admin Console, where no approval is needed. With the Bedrock Mantle provider, all seven keys are ignored.